**Q: We verify MCP skill files once, save them to disk, and check the modification time on reuse. Good enough?**

No. Comparing a modification time, or a stored digest label, is not verification under SEP-2640, the MCP Skills Extension (created 2026-04-23, Final). Caching is encouraged: hosts SHOULD cache verified skill content locally, filling the cache on demand as files are read rather than in bulk. For every file served from a disk cache, though, a host MUST do one of two things. It can keep the cache where only the host can write (not the model, its scripts or tools, or other users) and never modify files in place. Or it can recompute the SHA-256 digest from the cached bytes on each access, handling a mismatch with the entry's digest exactly as on a fresh read.